To make a saved Word copy follow the plant's own template, a skill looks at the example captured during setup. If it is a `.docx` sitting in the documents folder, that file is the starting point; if not, the layout is plain and the existing "template not on file" flag stays on the document. This rule for controlled documents is in Claude for Manufacturing's `shared/replies.md`, and the structure it preserves is the one recorded by the `onboarding` skill.